The agent in riv2025-long-horizon-coding-agent-demo, an archived Anthropic repository, has to learn when its infrastructure is ready, and it finds out by polling. Once CDK deploys succeed, the workflow `deploy-infrastructure.yml` writes JSON holding `status`, `ApiUrl`, `FrontendBucketName` and `DistributionId`. That JSON is stored in AWS SSM Parameter Store at the path `/claude-code/infra/deploy-state`, and the onboarding guide calls the parameter deploy-state.